`private_key`, `token_endpoint`, `issuer` and `audience` are the four required `auth` fields of an `oauth2_jwt_bearer` credential in the beta Claude Tag API for Claude Enterprise organizations. `private_key` is secret and holds an unencrypted RSA private key in PEM format. `token_endpoint` is the HTTPS URL where the JSON Web Token (JWT) is exchanged; an IP address, username, query or fragment isn't allowed in it. `issuer` supplies the `iss` claim and `audience` the `aud` claim. Three fields are optional: `subject` for `sub`, `scope` for the `scope` claim, and the integer `jwt_lifetime_seconds`, which defaults to 300.